**Our company builds a product on Claude. Can we pass Enterprise Frontier Safeguards on to our own customers, or is it only for us?**

You can offer it if your company is approved. As of December 17, 2026, approved companies can offer Enterprise Frontier Safeguards (EFS) to their own customers. Two conditions apply: the company making the offer has to be approved, and the customers receiving EFS have to be eligible. Offering EFS is in beta. Anthropic also publishes a list of the platforms where it's available, so check that list against the platform you use before you plan a rollout to customers.